A database administrator asks how the Claude apps gateway containers on AWS know that they are talking to the real RDS for PostgreSQL instance, and whether a certificate file should be checked in.

In the AWS example of the anthropics/claude-code repository, the database connection string uses `sslmode=verify-full`, and its trust anchor is the RDS CA bundle, which is baked into the gateway image. From the `terraform` directory, the bundle is downloaded before the image build:

```bash
curl -fL --proto '=https' -o ../rds-global-bundle.pem \
  https://truststore.pki.rds.amazonaws.com/global/global-bundle.pem
```

The file should not be committed. AWS rotates the bundle, so the practice is to download `rds-global-bundle.pem` when it is absent and keep it out of the repository.